**What identifier does Anthropic's Verification Portal want when I add a cloud account? I have our Google Cloud project number ready.**

For Google Cloud, the portal wants the project ID, not the project number. Open your linked accounts page at portal.anthropic.com/linked-accounts, click **Link account**, select your cloud, enter the ID, and click **Next**. The values by provider are:

- **AWS:** the 12-digit account ID, followed by an answer to **Which kind of AWS account is this?**
- **Google Cloud:** the project ID
- **Microsoft Azure:** the subscription ID and the directory (tenant) ID

The portal then displays the setup for the account you entered.